**`Tool ... is not sent to Claude` in the Claude Code debug log**

```text
Tool "mcp__<server>__<tool>" is not sent to Claude: its name has <N> characters and the API accepts at most 128
```

Claude Code records this line when an MCP tool's full name is too long for the API and the tool is left out. It is written in sessions started from the shell with `claude --debug`, and it goes to the debug log at `~/.claude/debug/<session-id>.txt`. `<N>` is the length of the name in characters.